Say a printout lists phases called "collect" and "rank", while the run actually announced "gather", "score" and "report". The two disagree, so the printout is set aside, the workflow counts as not obtained, and analysis rests on the run's events and threads. A name that merely stops at 64 characters is a different matter, because the event shortens names to that length. This comparison applies to dynamic workflows, the agent-written plans of Claude Managed Agents (beta), and the reference is the `workflow_run.created` event of that same run.